Run the command below in the deployment directory on each host of a Claude Enterprise MCP tunnel install to see when that host's server certificate ends:

```bash
sudo openssl x509 -in data/tls.crt -noout -enddate
```

Every host needs the check because added hosts don't renew; you copy each new certificate to them. On a Docker Compose install with a setup token or your own certificate authority (CA), the first host alone renews, using the daily schedule from setup.